Claude Platform on AWS and Claude Models on Google Cloud (Anthropic managed) are inference providers for Claude Desktop, and both are available starting in version 19.9903.0. Their availability covers organizations that run Claude Desktop on third-party (3P), which sends model inference to a provider set up by the organization. Anthropic stated the version number in a changelog entry on December 10, 2026.